Setting `model` on a request to `/v1/organizations/rate_limits`, the organization endpoint of the Claude Rate Limits API, reduces the response to the one entry that contains that model. The value can be a model ID or an alias. Each entry is a rate limit group, a set of limits that several model versions can share, so the result shows which group the string belongs to. The API is part of the Admin API and needs Admin API credentials. `model` is an organization-only parameter: the workspace rate limits endpoint doesn't accept it.